Picking the priciest option "to be safe" is how a parcel-locker startup ended up planning to sort every customer message with Claude Fable 5.2, at $8 per million input tokens and $40 per million output tokens. The task is simply labelling each message as lost parcel, broken door or billing.

Selecting a Claude model means establishing criteria first and then picking the model that meets them. The Choosing a model guide at platform.claude.com/docs/en/about-claude/models/choosing-a-model covers that process.

The startup's developer writes down what this job requires: high volume, quick replies and low cost per message. Claude Fable 5.2 is intended for demanding reasoning and long-horizon agentic work, and its latency is rated Moderate. Claude Haiku 5.5 (`claude-haiku-5-5`) is meant for high-volume, latency-sensitive tasks such as classification, extraction and routing, is rated Fastest, and starts from $0.10 per million input tokens and $0.50 per million output tokens. It matches the written criteria.